The `currency` field on a List Effective Spend Limits row holds the ISO 4217 code of the organization's billing currency, for example `"USD"`. It sets the unit for two other fields in the row, `amount` (the effective limit) and `period_to_date_spend` (spend so far in the period), and both are expressed in that currency's minor unit. The endpoint is the Claude API's beta `GET /v1/organizations/spend_limits/effective`, for Claude Enterprise organizations only.